**Finding what drives limits usage in Claude Code**

A Claude Code user wondering whether skills, subagents, plugins or a particular MCP server were consuming their limits could check a breakdown by category from May 22, 2026 onward. Version 2.1.149 added this view, including per-MCP-server cost, to the output of the `/usage` command.